**Building an admin screen in PHP for Claude Managed Agents. It needs an overview of environments plus a detail view for one. Which methods?**

Both live on `$client->beta->environments` in the Claude PHP SDK. For the overview, call `list()`, which lists your environments. For the detail view, call `retrieve()` with the ID of the environment you want.

```php
// Overview
$environments = $client->beta->environments->list();

// Detail view
$env = $client->beta->environments->retrieve($environment->id);
```

An environment is the object that a session references through its `environmentID` argument, and its ID looks like `env_...`. In the snippet, `$environment` stands for an environment object you already hold, such as the result of `$client->beta->environments->create()`. The ID is passed to `retrieve()` positionally.